A museum audio-guide studio has just parted ways with its technical director, who held the `admin` role in the studio's Claude Console organization. The remaining developer already removes ordinary members with a script and asks whether someone with full user-management rights can be handled the same way.

In a Claude Console organization the answer is yes: the Admin API, which manages members and their roles programmatically, can remove organization admins when the request uses the right credential. There is an exception. In a few organizations, the removal request returns a 400 error with any credential, so swapping keys or tokens won't fix it there.

The script should check that the request succeeded, because a failed removal leaves the director's access in place, and it should alert a person on a 400. Claude Enterprise organizations differ: their admins can't be removed through the Admin API and are removed in claude.ai organization settings.